`quickdesign video subtitle` is the QuickDesign CLI command that burns captions into a video. When a video is built from several segments, the QuickDesign skill in the anthropics/claude-plugins-community repository tells Claude to run this command on the final concatenated file, and not on each segment individually. The stated reason is timing: subtitling the joined video keeps caption timing continuous, with no caption restart at the segment cuts.

```bash
quickdesign video subtitle ./final.mp4 -o ./final-subbed.mp4 --wait
```